**How to get labels, schemas and preamble-free text from Claude 4.6 and later models without prefill**

Applications built on earlier Claude models often shaped output with a prefill, meaning the opening of an assistant message written by the developer for Claude to finish. Claude 4.6 and later models and Claude Mythos Preview do not support this on the last assistant turn. Pick the step below that matches the job your prefill did in your Claude API requests.

1. **If it forced JSON, YAML or a similar structure,** describe the structure in the prompt and ask Claude to conform to it. Claude 4.6 and later models can match complex schemas reliably on request, and retries make this approach stronger. You can also adopt structured outputs, the feature built to keep responses within a schema that you supply.

2. **If it constrained a classification,** define a tool that has an enum field (a field limited to a fixed set of values) and list your valid labels there. Structured outputs is the other recommended route for classification.

3. **If it skipped introductory text,** as a prefill like `Here is the requested summary:\n` did, add a direct instruction to the system prompt:

```text
Respond directly without preamble. Do not start with phrases like 'Here is...', 'Based on...', etc.
```

For the preamble case you can also direct Claude to write inside XML tags, use structured outputs, or use tool calling. When an occasional preamble still gets through, remove it in post-processing.